Your own history of Security posture attestation changes should set the threshold and window for spotting a person who edits unusually fast. First deduplicate the stored Compliance API Activity Feed activities by `id`, as any counting rule requires. Then keep only users' changes, group them per organization and user, and count. Anthropic's burst rule uses 10 changes and a sliding hour as example values:

```sql
type == "org_security_control_attestation_updated"
AND actor.type == "user_actor"
| group by organization_uuid, actor.user_id over a sliding 1 hour of created_at
| where count(distinct id) >= 10
```